# Design note: vault layout for an agent on Claude Managed Agents

**Context.** Our agent reads pages from Notion and calls several MCP servers. Its credentials will live in vaults, the Managed Agents credential store. This note records the platform rules that shape the layout.

**Key permissions.** Whatever a stored key permits, the agent is able to do. A key with more permissions than the task needs widens the blast radius if the agent behaves unexpectedly. The Notion task only reads, so we will store a key scoped to what that task requires and avoid reusing a broader one.

**Who can touch the vault.** Vaults are scoped to the API workspace. Any member with the developer role or higher can create vaults, read them and attach them. Reads expose metadata only, since secrets are write-only. A colleague cannot retrieve the Notion key, but can attach the vault to a session, which is a further reason to keep keys narrow.

**Capacity.** One vault holds at most 20 credentials of any type. We count MCP credentials and environment-variable credentials together when planning against that ceiling.

**Attachment timing.** Our launcher must know which vaults a job needs before it starts the session. `vault_ids` is set at session create, and an update request carrying that field is rejected.

**Environment choice.** The Notion key is an `environment_variable` credential. That type depends on Anthropic-managed egress and is not supported with self-hosted sandboxes, so this agent will run in a `cloud` environment.